**Changing how Claude sounds after the first voice conversation**

The voice picked when first starting voice mode (spoken conversations with Claude) is not permanent, and the options differ by language, since every language has its own voices. A mobile user changes voice and speed from inside voice mode by tapping the gear at the top right, which some iPhone chats place at the bottom left instead. A web or desktop user can hear each option by clicking it and stop the preview by clicking again. Those options are found under Settings > Capabilities, or under Settings > General when Voice is missing there, in Voice settings.